Keeping patient charts complete with less manual effort by reconciling external documents and historical data was one goal. More efficient triage and routing of inbox messages was a second. A third was showing proactive insights in more parts of the electronic health record, so that clinicians would not have to start a search each time. All three were forward-looking work rather than shipped features when Anthropic published its customer story about Elation Health, the primary care platform exploring them with Claude.